**Q: I upgraded the Anthropic Python SDK and an old script broke on `client.count_tokens()`. A tutorial I followed also uses `client.get_tokenizer()`. Is my install corrupted?**

The install is fine, and the tutorial is out of date. Version 0.39.0 of the Anthropic Python SDK (2024-11-04) removed both legacy methods as a breaking change. At that time their functionality was replaced by a beta API method:

```python
# Removed in 0.39.0
client.count_tokens
client.get_tokenizer

# Replacement named in the 0.39.0 release
client.beta.messages.count_tokens
```

`client.beta.messages.count_tokens()` supports newer models and all content functionality, such as images and PDFs. Any code written against the legacy methods has to be rewritten to run on 0.39.0 or later.